A product manager at a travel booking company looks at a chart after her team removed one specialist agent from their assistant. The score is up, replies are faster and fewer tokens are spent. She wants to know whether that means nothing was damaged along the way.

Step 1 (Baseline) of the skill in Anthropic's single-agent-loop-kit repository says the chart answers only half of it. Every comparison answers two questions: did the change make things better, and did it break something. Score, latency and token numbers answer the first. The second gets answered only where the eval has a task placed to notice the break. If no task exercises the behaviour that broke, the numbers stay quiet. For that reason the step follows the baseline run with two checks, one on chains of agents that hand work to each other and one on other likely breaks.